**Bringing Google data into a conversation already under way**

A thread has been running for a while, and now you want Claude to pull in an email or a calendar event. Name the service in your message, such as asking Claude to use Gmail or to check Google Calendar. That explicit mention is how an existing thread reaches the Claude Tag Google connector, provided the connector is on in the channel. Starting a new thread is the other route, since fresh threads pick it up without being asked.